**Just installed the sandbox chart with `runc` on self-hosted Claude Managed Agents. Do I go straight to kubectl to verify it?**

Run a session first, so that a sandbox starts and there is a pod to inspect. Two commands follow, one for the RuntimeClass (the object that picks the sandbox runtime and nodes) and one for the sandbox pods:

```bash
kubectl get runtimeclass runc
kubectl -n cma get pods -l anthropic.com/role=sandbox \
  -o custom-columns=NAME:.metadata.name,RUNTIME:.spec.runtimeClassName,NODE:.spec.nodeName
```

Expect `runc` as the handler in the first output. The second should list the session's pod with `runc` in the `RUNTIME` column and one of your sandbox nodes in the `NODE` column.